`created_by_actor_id`, `updated_by_actor_id` and `archived_by_actor_id` are fields of the Claude API's `BetaFederationIssuer` object. Each holds the tagged ID, prefixed `user_` or `svac_`, of the actor that created, last updated or archived the federation issuer, and each may be null. They pair with the date-time fields `created_at`, `updated_at` and `archived_at`, which say when those actions happened; `archived_at` can be null too.